**What is the webinar "Claude in Microsoft Foundry: Tool Integrations in Practice" actually about?**

It is an on-demand session on claude.com about getting an agent past the limits of prompting alone. Its starting point is that a single well-crafted prompt only gets an agent so far, and it shows how to go further with the tool integrations available for Claude in Microsoft Foundry hosted on Azure. The workflows are built from scratch during the session, with attention to the setup choices that matter most and how to get them right from the start. The featured speakers are Amanda Wong, who works in Applied AI at Anthropic, and Haoran Cheng, a Product Manager at Microsoft.